OpenTelemetry export on Claude Platform left beta on December 16, 2026. From that date, the telemetry destinations API accepts requests without the `telemetry-destinations-2026-08-11` beta header. A telemetry destination is the place that receives the spans the Claude API exports, so an integration that manages these destinations no longer has to include that header.